A supplier of commercial refrigeration units wants incoming requests assigned automatically. Its developer assumes that assignment just means choosing a department, until a dispatcher mentions that some customers get faster response commitments and that walk-in freezers go to two particular experts.

Before automating ticket routing with Claude on the Claude API, it is crucial to understand the existing ticketing system and what routing decides in it today. Three questions to put to the support team:

- Which criteria determine the service level agreement (SLA) or service offering applied to a ticket?
- Does routing determine which support tier or product specialist receives the ticket?
- How does the team prioritize tickets?

The developer sits with dispatchers and records their answers before writing the classification prompt. The more that is known about how people handle these cases, the better the developer can work with Claude to do the same job.